**Q: We sound different on social media than in proposals, so I assumed the "We Are / We Are Not" table in the Brand Voice plugin gets rewritten per channel. Correct?**

No. The guideline template in Tribe AI's Brand Voice plugin for Claude Cowork calls that table "the foundational brand identity anchor" and states that voice is constant: "it doesn't change by channel or audience." Each row pairs a voice attribute the brand has with a counterpart it should avoid:

```
| We Are | We Are Not |
|---|---|
| **[Attribute 1]** — [brief description] | **[Counter 1]** — [what to avoid] |
```

The differences you notice between social posts and proposals count as tone, which the template handles separately in its Tone-by-Context Matrix.